Running a design agency, Henrik relies on Box for files, Canva for visuals and Notion for planning. He wants to know what has been said about packaging know-how for Claude around those tools.

Anthropic's announcement of Agent Skills, folders of instructions, scripts, and resources that Claude loads when needed, quotes customer statements about all three. One says Skills teaches Claude how to work with Box content, so users can transform stored files into PowerPoint presentations, Excel spreadsheets, and Word documents that follow their organization's standards. Another says that Canva "plans to leverage Skills to customize agents" and to bring Canva deeper into agentic workflows, which describes a plan and not a finished feature. The third says Claude works seamlessly with Notion using Skills, with "Less prompt wrangling on complex tasks, more predictable results." These are customers' claims.